Per-message effort carries the same status wherever it appears: beta, through the Messages API. The feature uses a `system` message to set a new effort level for later turns of a Claude conversation. What differs from place to place is the set of models, because support is limited to select ones. Amazon Bedrock, Amazon Bedrock (`bedrock-runtime`) and Claude Platform on AWS each have a separate list, and so do the Anthropic-hosted and Azure-hosted forms of Microsoft Foundry. A developer should check the list for the exact platform and hosting option in use.